**Users sometimes add an instruction mid-run, and I bundle it with the tool results I send back to Claude. New turn or same turn for the task budget?**

Same turn. In the Claude API's task budgets beta (header `task-budgets-2026-03-13`, models such as `claude-opus-5-6`), the budget covers one agentic turn. A user message containing `tool_result` blocks continues the current turn, because your client is resolving tool calls that belong to it. New content placed alongside the results doesn't change that:

```json
{
  "role": "user",
  "content": [
    { "type": "tool_result", "tool_use_id": "toolu_01", "content": "<npm audit output>" },
    { "type": "text", "text": "List the riskiest package first." }
  ]
}
```

The existing budget keeps counting down. Only a user message with no tool results starts a new turn with a fresh budget.